A contractor adapting Claude for Manufacturing for a client finds that what one skill outputs does not quite match what the next skill expects. The quick fix that comes to mind is a small script between them that renames and reshapes the fields.

The first rule of the plugin's handoff contracts forbids that. Those contracts, kept in `shared/contracts/` of the plugin in anthropics/claude-plugins-official, define the shape one skill emits and another consumes, and rule 1 reads "No transformation step in between." The producer emits exactly what the consumer reads. A translation layer is a sign that one of the two skills has the wrong shape, and the fix belongs in the skill, not in a converter. The rule is stated specifically for the downtime record and holds for every contract, so he corrects the skill that deviates.